**Q: We're moving a service to a new language and reworking its architecture along the way. I assume the stress-test prompt in the Claude Code Migration Kit still applies, since we have a rulebook either way?**

It doesn't apply. The kit's stress-test prompt, `prompts/03-stress-test.md`, is valid only for structure-preserving migrations, meaning the same architecture and the same data structures in a new language. The prompt relies on a bakeoff: one translator follows the rulebook, another ports the same files natively without seeing it, and the differences serve as evidence about the rules. In a redesign, that comparison measures your redesign rather than your rules. The prompt points redesigning teams to the "If you're redesigning" part of the kit's README.